A documentation-generator service zips each customer's codebase and uploads the archive before every run. The developer wants the assistant to find the code already in a folder, on the right branch.

Claude Managed Agents (beta, header `managed-agents-2026-04-01`) mounts a GitHub repository through the `resources` array of the CreateSession body. The entry has `"type": "github_repository"` and two required fields, `url` and `authorization_token`. The optional `mount_path` sets the folder and defaults to `/workspace/<repo-name>`. The optional `checkout` takes a branch, or a commit as `{type: "commit", sha: "..."}`; leaving it out uses the repository's default branch.

```python
session = client.beta.sessions.create(
    agent="agent_abc123",
    environment_id="env_abc123",
    resources=[{
        "type": "github_repository",
        "url": "https://github.com/owner/repo",
        "authorization_token": "ghp_...",
        "mount_path": "/workspace/repo",
        "checkout": {"type": "branch", "name": "main"},
    }],
)
```

The Python SDK adds the beta header for this call.